An agent that can list a repository's skills before it has opened a single file is drawing on its system prompt. In the Claude Managed Agents beta, a `claude-sonnet-5-5` agent with the `anthropics/claude-cookbooks` GitHub repository mounted can report the `cookbook-audit` skill and where its `SKILL.md` instruction file lives, because that information was injected at session start. The mechanism is repository skill discovery, the scan of `.claude/skills/` at the repository root. Self-hosted sandboxes don't clone GitHub repositories, so it needs an `anthropic_cloud` environment.